To abandon something you have started entering in Claude Code, cancel the current input with Ctrl + C. The same key combination doubles as a way out of the program: pressed when nothing is in the prompt, it makes Claude Code exit. That second behavior can end a session you meant to keep open, so notice whether there is input to cancel first. Terminals and IDEs differ a little in their shortcuts; pressing `?` inside a session shows the list for your setup.